Claude's browser use tool is built for work that stays inside webpages. Its member tools, the individual actions it offers Claude, read the page and act on the page itself, and no full desktop environment is required. The computer use tool instead gives Claude screenshots and mouse and keyboard control of a desktop. When a task never leaves webpages, the browser use tool is the closer fit of the two.